**We embed Zoom meetings with Component View, and some of our actions fire twice. I'm also not sure we do anything special when someone reconnects. What should our event handling look like?**

The Zoom plugin's Meeting SDK Web Component View runbook gives three rules for event and state handling. Keep callback, promise and event handlers idempotent, so that running one again has no additional effect; the runbook's stated reason is to avoid duplicate actions. Handle reconnect and waiting-room transitions explicitly. And correlate meeting/session state changes with participant identity and role, so that each change is tied to who the participant is and what role they hold. The plugin is in Anthropic's `knowledge-work-plugins` repository.